**M365 Tenant Verification for Claude**

M365 Tenant Verification for Claude is the entry an admin opens in Microsoft Entra to remove the approval given to Claude for sensitivity label blocking, the Enterprise plan beta that blocks content with chosen Microsoft Purview labels. The admin needs at least the Cloud Application Administrator role. The steps are:

1. Go to Entra ID > Enterprise apps.
2. Set the application type filter to All applications.
3. Open M365 Tenant Verification for Claude.
4. Go to Properties and click "Delete."

The deletion takes the approval away from every Claude organization connected to that tenant.